**Ruby SDK. Minimum release where the beta Skills namespace returns the stable shapes?**

Ruby SDK 1.67.0. From that release on, `client.beta.skills` stops sending the `skills-2025-10-02` beta header to the Claude Skills API and returns the same shapes as `client.skills`. If you also maintain clients in other languages, these are the matching first releases:

- Python SDK 1.2.0
- TypeScript SDK 0.122.0
- Go SDK 1.68.0 (`client.Beta.Skills`)
- Java SDK 2.59.0 (`client.beta().skills()`)
- PHP SDK 0.45.0 (`$client->beta->skills`)
- C# SDK 12.44.0 (`client.Beta.Skills`)

Treat crossing one of these versions as a migration if you use the beta namespace: responses carry `display_name` and `latest_version_id`, and deleting a Skill also deletes all its versions. Earlier releases send the header even with no beta names passed.